**How do I tell our identity provider which gateway the access token is meant for when Claude Code does company sign-in?**

Use the `resource` field of `inferenceIdpOidc`, the managed Claude Code setting that has developers sign in to an LLM gateway with their company accounts. `resource` is a string that names the gateway the access token is for, and Claude Code sends it as an RFC 8707 resource indicator. Note that Claude Code sends the gateway an ID token by default; it sends the access token when `bearerTokenType` is `"access_token"`, which also makes `scopes` required. The whole setting needs Claude Code v2.1.347 or later.